An install link for the Claude Code VS Code extension is meant to open your editor from the browser. If it doesn't, allow the browser to open the editor when it asks. You can also install without the link: press `Cmd+Shift+X` on Mac or `Ctrl+Shift+X` on Windows and Linux inside the editor, then search for "Claude Code".